**Q: Claude Desktop on 3P won't accept the Google credentials JSON we pointed it at. The path is correct. What should I look at inside the file?**

Inspect three fields, since Claude Desktop on 3P may refuse a Google Cloud credentials file based on their values. A file can be refused when its `token_url` is outside Google's own services, when its `service_account_impersonation_url` is outside Google's own services, or when its `universe_domain` is anything other than `googleapis.com`. This concerns the file set in `inferenceVertexCredentialsFile`, which the app uses to authenticate to Google Cloud's Agent Platform (formerly Vertex AI). If yours is an `external_account` file, also confirm that `credential_source` is of type `file` or `url`, because `executable` sources are not supported.